A university instructor, Tomás, is assembling a reading list on agent development. He notices that one Slack example has left Anthropic's cookbook collection while another Slack example has stayed, and he wants to explain the difference to his students.

The dividing line is the format. The Slack × Claude Managed Agents example, built on Anthropic's hosted runtime for stateful, tool-using agents, is a runnable app rather than a notebook. Anthropic's claude-cookbooks README says that runnable apps belong in `anthropics/claude-quickstarts`, so the example moved there, to `managed-agents/slack`.

The `anthropics/claude-cookbooks` repository keeps the notebook demos. One of them is `slack_data_bot.ipynb`, which wraps a data analyst agent in a Slack bot that returns a report in the thread when mentioned with a CSV. Tomás therefore lists claude-quickstarts for the app and claude-cookbooks for the notebook.